A bidder at an online livestock auction found two identical bids placed in her name. The agent had asked once, but the auction client restarted mid-call and forgot what it had begun.

In a Claude Managed Agents session created with async tools, several idle events can list the same call, even one already started. Running each call once takes two records in storage that outlives the client: the call's event ID, written before the call starts, and its result, written before it is sent. In Python, with `db` as the developer's own durable store:

```python
def run_once(call):
    if db.has_started(call.id):
        return
    db.mark_started(call.id)        # before starting
    text = place_bid(call)
    db.save_result(call.id, text)   # before sending
    client.beta.sessions.events.send(session.id, events=[{
        "type": "user.custom_tool_result",
        "custom_tool_use_id": call.id,
        "content": [{"type": "text", "text": text}],
        "is_error": False,
    }])
```

An in-memory set would have been lost in the restart.